MCP servers in Claude Managed Agents (beta) are declared on the agent, while the credentials they need are supplied through a vault on the session. This splits what the Claude Agent SDK keeps together: its `mcp_servers` option, `mcpServers` in TypeScript, configures and authenticates servers in one place. During a migration, the server declarations go into the agent definition and the credentials go into a vault.